Which AWS route suits a team that prefers Claude Mythos models? A water-meter manufacturer faces that question while building a rig where Claude operates a desktop calibration utility by looking at the screen and clicking.

The rig needs the computer use tool, Claude's screenshot, mouse and keyboard feature, and its Mythos coverage differs by platform:

| Platform | Mythos models available |
| --- | --- |
| Claude API, Claude Models on Google Cloud (Anthropic managed and Google managed), Microsoft Foundry (hosted on Anthropic) | 5.2, 5.1, 5 |
| Amazon Bedrock | 5.1, 5 |
| Amazon Bedrock (bedrock-runtime) | 5.2, 5.1 |
| Claude Platform on AWS | None listed |
| Microsoft Foundry (hosted on Azure) | None listed |

Among the AWS routes, Claude Mythos 5.2 appears only on bedrock-runtime and Claude Mythos 5 only on Amazon Bedrock. Claude Mythos 5.1 is the one version that both Bedrock offerings list.